A customer profile can have a live connection to your app, have lost its connections, or never have had one. In the Claude Platform OAuth beta, the user profiles API reports those cases in `connection_status.type` as `connected`, `disconnected` and `not_connected`, in that order. The Claude Console words the same three cases as **Linked**, **Unlinked** and **Not linked**. Seeing those labels, or the **Unlink** option, requires the Admin role.